**Does the cloud platform limit the user profile access type?**

Developers who call Claude through Claude Models on Google Cloud (Google managed) or Amazon Bedrock may wonder whether the platform forces one kind of user profile when attributing requests to end customers. On these two platforms it does not. The setting in question is the user profile's access type, and either option is accepted: `passthrough` or `application`.